A transparency log, currently in beta, is what makes Access Transparency events tamper-evident. Access Transparency reports access to an organization's covered content by Anthropic personnel, and each event recorded after the organization's log is created is also committed to that log. Because the log is signed and append-only, the organization can verify it independently of Anthropic's serving systems. The commitment applies only to events recorded once the log exists.